While reviewing a pull request, a team lead sees that a junior colleague took a Zoom URL path from a sample workflow, and she asks whether samples are the right place to copy paths from. In the Zoom plugin, a partner-built Claude plugin in anthropics/knowledge-work-plugins, the answer is no. The rest-api skill separates two jobs.

The Virtual Agent reference file, `skills/rest-api/references/virtual-agent.md`, is meant for endpoint discovery and inventory. Its methods and paths are generated from the official Zoom API Hub `paths` object. The skill's `examples/` folder, written as `../examples/` from the reference, is for orchestration patterns, meaning how calls fit together in a workflow, and it is not the canonical source of path names. The lead asks her colleague to keep the flow from the example but confirm each Zoom Virtual Agent API path against the reference file.